**When paging is impossible**

Slack @-mentions don't get through Do-Not-Disturb, so a team that relies on one for urgent findings has only business-hours-grade coverage. Anthropic's On-Call Kit flags this as a known limitation of one of its three options for a page-severity finding that can't be paged, whether the page call failed or no pager was bound. Besides mentioning the escalation group in the channel, Claude can post to an always-watched channel or hold for the morning log. The team picks during the setup Interview, never mid-incident, and ONCALL.md records the choice as fallback alerting.